When the steps for handling a live artifact (an artifact made in Claude Cowork before August 19, 2026) don't match what a user sees, the message box is the place to check. "Chat" and "Cowork" options that have disappeared from it signal that the two have been combined. That user is on the new Claude experience, where some of those steps may appear differently.